**I'm on a corp dev team and curious what I'd really get back if I asked the S&P Global plugin in Claude for a tear sheet on a target. Is there a worked example?**

There is one on the plugin's Claude Marketplace listing. The example prompt reads "Make a corporate development tear sheet on BNY Mellon". According to the listing, the result is a cleanly formatted document with four kinds of content: financials, peer comps (comparisons with peer companies), fit analysis and integration considerations. The data is sourced from S&P Capital IQ. The listing offers this prompt to illustrate generating a company tear sheet on demand with the S&P Global plugin.